**Q: Can our Claude internal help contact be a link to our ticketing portal? Failing that, does it have to be one individual's address?**

A link won't work, because the internal help contact must be an email address. It doesn't need to belong to one individual, though: the Email field can hold a shared inbox, such as your IT help desk's. One more restriction applies, which is that the address can't include accented or non-Latin characters.

This contact is the person or team members of a Claude Team or Enterprise organization reach about access, seats, and features the organization manages. A Primary Owner or Owner enters the address in the Internal help contact section and clicks "Save changes."